**I wrote a hook that returns `"allow"` for everything so Claude Code would quit asking. I have no ask rules, and a few calls still stop for approval. What's left?**

Three kinds of calls keep prompting in Claude Code even when a hook, a custom shell command that evaluates permissions at runtime, returns `"allow"`:

- MCP tools marked `requiresUserInteraction`.
- Reads from network paths.
- Connector tools that your organization set to `ask`, in sessions where that setting reaches Claude Code.

Compare the calls that interrupt you against that list. Permission mode can matter too: in plan mode, a `PreToolUse` hook's `"allow"` does nothing for a file edit or another call that isn't read-only, apart from `ExitPlanMode`.